While timing a Claude Code job that launches a dozen reviewers with the same opening instructions, Ben notices that one starts immediately and the others pause for a few seconds. He wonders whether to remove the pause.

It is deliberate. When a workflow fan-out starts several agents that share a prompt-cache prefix, meaning the same cacheable beginning of the prompt, Claude Code holds all but the first until the first response begins. The rest then read the cached prefix instead of each processing it uncached.

In Claude Code v2.1.229 or later, `CLAUDE_CODE_WORKFLOW_PREFIX_STAGGER_MS` caps that wait in milliseconds, with a default of `5000`. Ben can allow up to ten seconds:

```bash
export CLAUDE_CODE_WORKFLOW_PREFIX_STAGGER_MS=10000
claude
```

Setting it to `0` disables the wait. Agents also never wait when `DISABLE_PROMPT_CACHING` is set, whatever value the variable holds.